**It's called a status "line," so I take it Claude Code limits me to a single row?**

Despite the name, you can have several. A Claude Code status line script can print multiple lines, and each `echo` or `print` statement displays as a separate row in the bar at the bottom of the interface. This Bash script reads the JSON session data from stdin with `jq` and produces two rows:

```bash
#!/bin/bash
input=$(cat)
MODEL=$(echo "$input" | jq -r '.model.display_name')
PCT=$(echo "$input" | jq -r '.context_window.used_percentage // 0' | cut -d. -f1)
echo "[$MODEL]"
echo "${PCT}% context"
```

The first `echo` puts the model name on the top row, and the second puts the context window percentage beneath it.